# Minutes: Platform Team Meeting, July 1, 2026

**1. Tunnel scripts.** Priya reported that the management API for MCP tunnels (research preview) moved on June 22, 2026. Our scripts still call `/v1/organizations/tunnels` on the Admin API, which remained available during a migration window. *Action:* port them to `/v1/tunnels` on the Claude API, send `anthropic-beta: mcp-tunnels-2026-06-22`, and use the `workspace:manage_tunnels` WIF scope.

**2. Session browser.** Our Claude Managed Agents admin page caches every visited page so that users can go back. Tomás noted that since June 30, 2026, `GET /v1/sessions` has returned a `prev_page` cursor beside `next_page`. *Action:* pass the `prev_page` value as the `page` parameter and delete the cache.

**3. Client-side throttles.** Our throttle assumes different ceilings per model family. On June 26, 2026, Claude API rate limits were raised, and Claude Sonnet and Claude Haiku limits were matched to Claude Opus at every usage tier. Anthropic required nothing from us. *Action:* revisit our own hard-coded values.

**4. Leftover fast mode flag.** One job sends `speed: "fast"` to `claude-opus-4-6`. Fast mode for Claude Opus 4.6 was removed on June 29, 2026, so the job ran without errors at standard speed and standard rates, as `usage.speed` in its responses confirmed. *Decision:* the job needs fast mode, so it migrates to Claude Opus 4.8.

**5. Research group request.** Our researchers want to rerun a study on Claude Opus 4 and Claude Sonnet 4. Both were retired on June 15, 2026, and Claude API requests to them return an error. *Action:* the group will request ongoing access through the External Researcher Access Program.